**Q: I've practiced long enough that I want to know where any answer came from. A colleague told me the tools in Claude for Legal's artifact gallery point back to their sources. Is she right?**

She is right. Anthropic's changelog says that in the Claude for Legal artifact gallery, each answer or output links to its source. The gallery is a collection of artifacts, meaning interactive tools such as trackers and dashboards for specific legal tasks, with names such as Cite check, Jurisdiction survey matrix and Regulatory horizon scan. The statement about links covers both answers and outputs, so a result from one of these tools comes with a link to where it came from.